**Q: My PR shows "Waiting on human review from any person (1/2)", but nobody has reviewed it yet. Where did the 1 come from, and do I need two reviewers?**

In that Claude Approvals title, the first number is the approvals counted so far and the second is the approvals that the repository's policy asks for. The author usually counts as one already, so the 1 is most likely you, and one more approval is needed. Ask someone with write access to approve.

The wording varies. The title can leave out "from any person", or it can name the people or the team that a policy rule asks for. When it names people or a team without saying "any person", the numbers count only approvals from those people or that team.